Multiplying $100 by 5 seats and 16 remaining days, then dividing by the 31 days in January, gives $258.06. That sum is billed on January 15 and covers the seat upgrades for January. Anthropic offers it as a worked case of moving five Standard seats to Premium on a Claude Team plan with monthly billing, using US pricing with taxes left out.